Lex from SigmaStudioz is the author credited for a Claude marketplace plugin that contains exactly one skill. That skill carries the identifier `what-if-the-steward-built-this`, and it is the only item shown under "What's included" on the plugin's page at claude.com. The plugin that packages it is titled What If the Steward Built This.